**Order of Anthropic's suggested advisor blocks**

Anthropic's suggested coding prompt for the advisor tool (`advisor_20260301`, beta in the Claude Messages API) has two blocks with a fixed order. The timing block, which tells the executor model when to consult the stronger advisor model, is prepended to the executor's system prompt. The advice-handling block, which covers how to treat the guidance, goes directly after it. Any other sentence mentioning the advisor comes later. This arrangement targets consistent timing and around two to three advisor calls for each coding task.